An open-source maintainer is building an MCP SDK with both server and client halves. Early users are hand-editing tool schemas and assembling HTTP headers themselves so that proxies can see a tool argument, and he wants to know what the library should take over.

SEP-2243 (created 2026-02-04, Final) lists implementation requirements for the Model Context Protocol's Streamable HTTP headers. Server SDKs provide a mechanism, such as an attribute or decorator, for marking parameters with `x-mcp-header`, the schema annotation that mirrors a parameter into an `Mcp-Param-` header. Client SDKs implement the client behavior for extracting and encoding header values, for example sending `"us-west1"` as `Mcp-Param-Region: us-west1` and `"日本語"` as `Mcp-Param-Text: =?base64?5pel5pys6Kqe?=`. Both sides must also validate header/body consistency. He should build against the current MCP specification, which is authoritative where it differs from the SEP.